The exam-forecast skill in the claude-for-legal law-student plugin looks at what is missing as well as what recurs, under the label absent patterns. Two kinds are noted. Topics covered in class that have never been tested on past exams should not be skipped, but they should not be weighted heavily either. Topics tested on past exams that are not in the student's current syllabus are, in the skill's words, "probably not coming back".